The head of a small research boutique needs a finished report that opens in Word, and she wants to know whether an automated workflow will hand her a plain-text file with pound signs for headings.

The initiating-coverage skill in the equity-research plugin of Anthropic's financial-services repository rules that out. Step 6 of Task 5 (Report Assembly) says: "Create actual DOCX file, NOT markdown."

Assembly proceeds in phases, in an order the skill calls the most efficient. Phase A builds the structure in four steps. It creates the DOCX document, sets up professional styling (fonts, headers, footers), creates Page 1 for the Investment Summary, and adds a Table of Contents placeholder. The Page 1 text is written last, after all analysis is complete. Task 5 must not start at all unless Tasks 1-4 are complete.